A team maintains a nightly shell script that checks on an agent generating release notes with Claude Managed Agents. A developer who likes watching sessions by hand with `ant beta:sessions connect` plans to drop that same command into the script, capture its output, and feed it a follow-up message.

That command is the wrong fit for unattended use. Unless it is run with `--web` (which opens a session viewer in a browser), `ant beta:sessions connect` needs an interactive terminal. For scripts, the ant CLI offers two other commands:

- `ant beta:sessions:events stream`, for streaming the session's events
- `ant beta:sessions:events send`, for sending events to the session

The nightly script should be built on that pair. The developer can keep `ant beta:sessions connect`, which requires CLI version 1.32.0 or later, for times when a person is at the keyboard.